A home-renovation estimator receives long project descriptions along with photos of each room. Its developer chops the text into small pieces and runs the photos through a separate captioning step before asking Claude Opus 4.7 for a quote.

Both workarounds can probably be removed. Claude Opus 4.7 accepts text and images as input, so the photos can be sent together with the description. Its context window, the amount of material it can work with in a request, is 1M tokens, roughly 555k words. On the synchronous Messages API, a response can be up to 128K tokens long. Output is text only, so the model can write the estimate but does not return an image of the finished room.